`sponsor_only` is a flag on claims extracted by the Clinical Trial Forecast skill in Anthropic's anthropics/life-sciences repository. The claim-extraction prompt tells Claude to set it to true in two cases. One is when the substance of the claim rests only on the person's request or the background they supplied. The other is when the claim is purely the forecast's own judgement, with nothing public to check.